**Q: Where do I look for preserved-thinking results on Claude Platform on AWS? I expected a diagnosis header on successful calls.**

Look in the API response, because that is the only place where the outcome is visible. This holds on every cloud platform that runs the check: Amazon Bedrock, Claude Platform on AWS, Google Cloud and Microsoft Foundry. The check applies to models with preserved thinking, such as Claude Opus 5.5, and compares each replayed `thinking` block's `signature` with the conversation you sent. The diagnosis header, which names the first failing block's cause, isn't guaranteed on a 200 response, since forwarding it there is up to the platform. Capture the responses themselves in your logs rather than depending on that header.